`jti_reused` failures in Workload Identity Federation are usually caused by retry loops. JWTs with a `jti` claim are single-use by default, so resending one that was already exchanged for a Claude API access token is rejected. A workload that fetches its own tokens from its identity provider should mint a fresh JWT for every exchange and avoid presenting a cached one.